No participant can be enrolled until an Institutional Review Board (IRB) has approved the protocol and the consent form alike, and no protocol amendment can take effect until the IRB has reviewed and approved it. An author gets these two conditions with either choice of wording, because statement (1) and statement (2) both contain them. The statements belong to the Statement of Compliance in the NIH/FDA protocol template within the clinical-trial-protocol skill of Anthropic's `anthropics/healthcare` repository.